**When an authenticating proxy sits in front of Bedrock**

Some organizations send Amazon Bedrock traffic through a proxy that authenticates callers and makes the Bedrock requests with AWS credentials of its own. Claude Desktop on 3P supports that arrangement without any per-device preparation: people log in with their organization's identity provider, and the proxy is where individual users are identified. The approach is named identity provider sign-in, and the configuration key for it is `inferenceIdpOidc`.